Working through supplier quotes in prose, or making a separate tool call for every supplier, is what one StockPilot skill tells Claude to avoid, along with comparing quotes by description. Its reasoning is that a supplier ranking is a calculation rather than a matter of judgment, so the calculation belongs in a brief Python script run via code execution. The instruction comes from `supplier-selection`, a skill in Anthropic's anthropics/cwc-workshops repository.